# Decision guide: which answer should a Claude Code PreToolUse hook give?

A `PreToolUse` hook in Claude Code is a command that runs before a tool call executes. With exit codes alone it can only block or stay silent. Anything finer requires exiting 0 and printing a JSON object to stdout. Pick one style per hook: exit 2 with a stderr message, or exit 0 with JSON.

In the JSON style, `permissionDecision` inside `hookSpecificOutput` carries the answer.

**To refuse the call and explain why, return `"deny"`.** Claude Code cancels the tool call and passes `permissionDecisionReason` to Claude:

```json
{
  "hookSpecificOutput": {
    "hookEventName": "PreToolUse",
    "permissionDecision": "deny",
    "permissionDecisionReason": "Use rg instead of grep for better performance"
  }
}
```

**To let a person decide, return `"ask"`.** The user is shown the normal permission prompt.

**To skip the interactive permission prompt, return `"allow"`.** This value has limits. Deny and ask rules remain in force, enterprise managed deny lists included. Prompts also still appear for:

- reads from network paths
- MCP tools marked `requiresUserInteraction`
- calls to tools that an Agent SDK app marks `always_ask`, unless the permission mode approves the call
- connector tools that your organization set to `ask`, in sessions where that setting reaches Claude Code

**To hand the decision to a wrapping program, return `"defer"`.** This fourth value is available in non-interactive mode with the `-p` flag. The turn ends with the tool call preserved, which lets an Agent SDK wrapper gather input and then resume.